A lower Claude API bill may be a real saving, or it may come with worse output, and the dollar figure alone cannot show which. Telling the two apart takes something that checks the results of the project's LLM calls: an eval, a test suite, or outcome checks. In the `/claude-api cost-optimize` workflow this check is named the quality bar, and a project lacking it gets a prominent note in the report.